# Administrator briefing: Claude Code 2.1.2 through 2.1.5

This briefing covers deployment and update changes to Claude Code, Anthropic's agentic coding tool.

**Action required on Windows.** Version 2.1.2 deprecated one location for the managed settings file and told administrators to migrate to another:

```
Deprecated: C:\ProgramData\ClaudeCode\managed-settings.json
Migrate to: C:\Program Files\ClaudeCode\managed-settings.json
```

That release also added support for installations made with Windows Package Manager (winget), including automatic detection and update instructions.

**Updates.** The `FORCE_AUTOUPDATE_PLUGINS` environment variable, new in 2.1.2, allows plugins to autoupdate even when the main auto-updater is disabled. One version later, 2.1.3 gave `/config` a toggle between two release channels, `stable` and `latest`.

**Environment controls.** Two later releases each added a variable:

- `CLAUDE_CODE_DISABLE_BACKGROUND_TASKS` (2.1.4) switches off all background task functionality, which includes auto-backgrounding and the Ctrl+B shortcut.
- `CLAUDE_CODE_TMPDIR` (2.1.5) overrides the temp directory that holds internal temp files. It is useful where an environment has custom temp directory requirements.

**Notes for internal developers.** Teams building on the SDK should know that 2.1.2 changed the minimum peer dependency on the zod package to ^4.0.0. Authors of SessionStart hooks received a new input field in the same version, `agent_type`, which is populated if `--agent` is specified.

**Notes for user support.** Slash commands and skills were merged in 2.1.3 to simplify the mental model. The merge brought no change in behavior.